**I inherited a self-hosted Claude Managed Agents install and spotted `OTEL_LOGS_EXPORTER` in its configuration. Does that matter for going to 0.20.0?**

Yes. `OTEL_LOGS_EXPORTER` is one of three things that call for a review of headers and telemetry when you move to 0.20.0. The others are the `inference.headers` setting and exported traces, so look for those in the install as well.

Without the review, any of these might happen:

- The server doesn't start.
- The server exports its log.
- MCP calls and model calls are rejected.

Do the check before the maintenance window begins.